**Glossary: terms for warming the Claude API prompt cache**

**Pre-warm request.** A Messages API request with `max_tokens: 0`. The API reads the prompt, writes the cache at any `cache_control` breakpoint and returns without generating output. Its goal is a lower time-to-first-token on the user's first real request.

**One-token workaround.** The habit, found in some applications, of warming the cache with `max_tokens: 1`. Replace it with `max_tokens: 0` where the request permits. With a budget of zero the intent is unambiguous, no output tokens are billed, and the application has no single-token reply to discard.

**Incompatible setting.** An option that implies output, which a zero-token budget cannot produce. A `max_tokens: 0` request fails with `invalid_request_error` when it contains any of these four:

- streaming, set with `stream: true`
- extended thinking, set with `thinking.type: "enabled"`
- structured outputs, set with `output_config.format`
- a `tool_choice` of `{"type": "tool", ...}` or `{"type": "any"}`

**Batch restriction.** The rule that `max_tokens: 0` is rejected inside a Message Batches request. Two reasons explain it. Time-to-first-token does not apply to batch processing, so pre-warming has nothing to improve there. A cache entry written during a batch would also likely expire before the follow-up request runs.

**Prompt caching recipe.** A page in Anthropic's Claude Cookbook, at https://platform.claude.com/cookbook/misc-prompt-caching, with detailed examples and best practices for developers who are getting started with prompt caching.